**Q: Every time I start Claude Code I end up re-explaining our conventions and how the repo is laid out. Where do I write that down once? And what if some guidance only matters for certain files?**

Write the general context and conventions in `CLAUDE.md`. Claude Code loads its instructions in every session.

For guidance on a single topic, add Markdown files under `rules/`. Each `rules/*.md` file holds topic-scoped instructions and can optionally be path-gated, meaning a `paths` field in its frontmatter limits it to matching files.

Both kinds exist at project scope and at global scope. The project versions, `CLAUDE.md` at the repository root and the files in `.claude/rules/`, are meant to be committed so the team shares them. The global versions live under `~/.claude/` and apply to all your projects.